# The Single Loop Plan Template: Header, Status, Verdicts and Prompt Notes

Anthropic's single-agent-loop-kit repository on GitHub is a starter kit for moving a multi-agent system, in which a router or orchestrator sits in front of specialist subagents, toward one agent loop that loads skills and tools on demand. It is a reference implementation that is not maintained. The file `skill/templates/PLAN.md` is the fill-in document that tracks such a move.

Titled "Single loop plan", the template starts with two header lines: the audit date, and the repo and commit, where "not a git repo" is an accepted entry. Eight sections follow: Status, Verdicts, Prompt notes, Evals, Worklist, Changes, Open questions for owners, and "Left as it is, and why".

Status holds two checkboxes:

```markdown
- [ ] Verdicts agreed with the person (end of step 0)
- [ ] Main eval agreed and baseline measured (end of step 1)
```

These boxes tell a new session where to resume. It begins at the first unticked status box, and after that at the first unticked worklist item.

Verdicts is a table with a row per agent. Besides the agent's name, a row carries the verdict, the reason in one sentence, the evidence and the confidence. Beneath the table is a list of glue that disappears as subagents fold, meaning as each becomes a skill and tools in the main agent. The template names routers, classifiers, planners and context passing as such glue.

Prompt notes collects what the fold step will need from each prompt. Four kinds of note are called for: hard limits that belong in tools, persona to drop, instructions about other agents, and router rules that conflict.